**How to Keep a Corp Dev Tear Sheet to Two Pages**

These steps come from the Corporate Development (Corp Dev) template of the tear-sheet skill in the S&P Global plugin (anthropics/financial-services repository). The template produces an acquisition-target profile with a target length of 2 pages. Both pages can be filled with substantive content, but the profile must not spill to a third unless the user explicitly requests a longer format.

**Step 1: Estimate before rendering.** The template tells Claude to estimate the page count mentally first. Strategic Fit (3 long bullets) and Integration Considerations (4 bullets) can together consume a full page. If they do, the Strategic Fit bullets are compressed first.

**Step 2: If content exceeds 2 pages, cut in order.** Each cut is completed before the next one begins.

1. Omit the Ownership Snapshot (section 7) entirely.
2. Reduce the Customer Analysis prose under Revenue Mix (section 3) to 2 sentences max.
3. In Valuation Context (section 6), keep the peer comp table and cut the interpretive paragraph below it.
4. In Precedent Transactions (section 6b), keep the "not available" note, and remove it if space is critical.
5. For Capital Structure, keep the table and cut the interpretive paragraph below it.
6. Compress each Strategic Fit Analysis (section 4) bullet to 2-3 sentences max, without removing that section.

**Step 3: Leave the protected parts alone.** Three parts are never cut for space: Business & Product Overview (section 2), the core table of the Financial Summary (section 5) and Integration Considerations (section 8).